**Curious why the Claude compaction sample adds output tokens when sizing the conversation. Aren't those already spent?**

The reply comes back as input. The next request sends it along with the rest of the history, so Anthropic's Python example for keep-tail compaction (a Claude API beta, `compact-2026-09-04`, that summarizes older turns and keeps recent ones verbatim) counts both numbers:

```python
COMPACT_AT_TOKENS = 2000

conversation_tokens = response.usage.input_tokens + response.usage.output_tokens
```

Here `response` is the result of the latest ordinary turn, and the total is compared with `COMPACT_AT_TOKENS` to decide whether to compact. The value 2000 is low only so that a short demo conversation triggers compaction. In your application, set the threshold near your real input budget.